**Two teams, one codebase**

The payments team and the platform team at a fintech startup both want their own Claude Security project over a shared monorepo. Lena, the security engineer, remembers someone adjusting whether that is allowed and wants to see the current state of that decision. The Claude Security setting "Overlapping projects" governs whether more than one project may cover the same code.

Changes to it show up in the Claude Compliance API. Lena calls `GET /v1/compliance/activities` and reads the `updates` array of each `ClaudeOrganizationSettingsUpdated` activity for type `claude_security_overlapping_projects_enabled`.

```json
{
  "type": "claude_security_overlapping_projects_enabled",
  "previous_value": true,
  "current_value": null
}
```

Null has a defined meaning in both fields: the setting is not set (or was not set) for the organization, so the default, off, applies. In this example, overlapping projects are off after the change.